**Q: Our self-hosted environment worker on Claude Platform on AWS has `Get*` permissions, yet it can't poll for work. Polling is just a GET request, so why wouldn't `GetEnvironment` cover it?**

The HTTP method doesn't decide the IAM action here. `GET /v1/environments/{id}/work/poll` maps to `ProcessEnvironmentWork`, which a `Get*` wildcard does not match. Add `aws-external-anthropic:ProcessEnvironmentWork` to the worker's policy.

That same action authorizes the worker's `POST` calls on a work item:

- `POST /v1/environments/{id}/work/{work_id}`
- `POST /v1/environments/{id}/work/{work_id}/ack`
- `POST /v1/environments/{id}/work/{work_id}/heartbeat`
- `POST /v1/environments/{id}/work/{work_id}/stop`

If you prefer a managed policy, `AnthropicSelfHostedEnvironmentAccess` includes both `ProcessEnvironmentWork` and `GetEnvironment`.